**Timestamp rules for `starting_at` and `ending_at`**

`starting_at` is inclusive and `ending_at` is exclusive in the Usage and Cost Analytics API, a beta API on Claude Platform. Both are RFC 3339 timestamps with a UTC offset, for example `2026-09-01T00:00:00Z`. A request with `starting_at=2026-09-01T00:00:00Z` and `ending_at=2026-09-08T00:00:00Z` therefore covers September 1 through September 7 in UTC and includes nothing from September 8.